Dispatchers at a freight brokerage draft carrier emails in a logistics tool, and the brokerage pays for that Claude usage. The tool's developer wants each request tied to a dispatcher and considers sending the dispatcher's own profile ID or work email.

Under Linked billing, a beta Claude Platform feature that charges Claude API requests to a customer's Claude organization, a customer-paid request sends the ID of the user profile linked for the customer's organization. To also tell Anthropic which person a request comes from, the tool puts an opaque ID in `metadata.user_id`, never a name, email address, or phone number. With the Python SDK:

```python
import anthropic

client = anthropic.Anthropic()

message = client.beta.messages.create(
    model="claude-opus-5-6",
    max_tokens=1024,
    messages=[{"role": "user", "content": "Draft a pickup confirmation."}],
    betas=["user-profiles-billing-2026-10-01"],
    user_profile_id="uprof_01HV9Z",  # the brokerage's profile
    billing_policy={"type": "billing_policy", "bill_to": "user_profile"},
    metadata={"user_id": "d-7f3a91"},  # opaque ID for the dispatcher
)
```

The beta header is required because the request sends `billing_policy`.